**Swapping `us.` and `arn:aws:` prefixes for a gateway Bedrock upstream**

The `us.` inference profiles in the Claude apps gateway's built-in catalog must give way to `us-gov.` profiles when the Amazon Bedrock upstream's `region` is `us-gov-west-1` or `us-gov-east-1`. Running `aws bedrock list-inference-profiles --region <region>` shows which profiles the account has. IAM permissions change the same way: `us.anthropic.*` becomes `us-gov.anthropic.*`, and `arn:aws:` becomes `arn:aws-us-gov:`. Mixed setups carry a risk, because an entire conversation can silently reach an upstream in a non-GovCloud location unless upstream `groups` lists stop it. These are the adjustments for running in AWS GovCloud (US).